**Structured outputs as a latency tool**

Structured outputs is the Claude API feature that enforces an output shape, using a schema for the response format. It suits cases where a free-text answer would arrive with a preamble or would have to be parsed by the application. A preamble consists of output tokens, which the model writes one at a time, so enforcing the shape takes that text off the wait.